**When the Compliance API cannot be turned off**

Disabling the Compliance API does not always go through. If an organization has a feature that depends on it, the Claude API can refuse a `disabled` request to `POST /v1/organizations/compliance_settings` that would switch it off. Reading the error message reveals the feature that blocks the change, and Anthropic support is the contact for assistance. The refusal is an HTTP 400 response whose `error.details.error_code` is `compliance_api_in_use`.